**Reaching the third-party settings from the Claude Desktop login screen**

Setting up third-party inference on a single machine starts before any sign-in: open Claude Desktop, leave the login screen as it is, and don't create an Anthropic account. Windows and Linux (beta) users click the ☰ application menu in the top-left of that screen, while Mac users go to the macOS menu bar. From there, **Help → Troubleshooting → Enable Developer Mode** comes first. The in-app configuration window for Claude Desktop on third-party (3P) then opens with **Developer → Configure Third-Party Inference…**.